Marisol, a research coordinator at a pain clinic, is drafting a trial protocol and knows that some participants will need extra relief when the tested drug is not enough. She wants to know where that belongs. The NIH/FDA clinical trial protocol template, shipped as FDA-Clinical-Protocol-Template.md with the clinical-trial-protocol skill in Anthropic's anthropics/healthcare GitHub repository, gives it a home: Section 6.5.1, "Rescue Medicine", under 6.5 Concomitant Therapy. There she lists all medications, treatments and/or procedures that may be provided during the study for "rescue therapy", together with the relevant instructions about administering rescue medications. If her trial offered no such therapy, she would still keep the heading and note it as not-applicable, because the template asks authors to include every section in the same order and to mark the ones that do not apply.